A credential that lasts only a short time and acts as a specific person or service account is one of the two ways to manage a Claude Console organization (`platform.claude.com`). It contrasts with the Console Admin API key, a stored secret owned by the organization. This short-lived option is the token with the `org:admin` scope. If that scope is all it carries, calling Claude is beyond what it can do.